A wedding-planning app wants each vendor enquiry reduced to a record with the couple's name and, nested inside, a venue with its own fields. The developer closed the outer record to extra keys and assumed the nested part inherited that.

With Claude structured outputs, which make a response follow a JSON schema sent in `output_config.format`, the rule applies to each object separately. A raw schema must set `additionalProperties` to `false` on every object, so the venue needs its own line:

```json
{
  "type": "object",
  "properties": {
    "couple": {"type": "string"},
    "venue": {
      "type": "object",
      "properties": {"name": {"type": "string"}, "outdoor": {"type": "boolean"}},
      "required": ["name", "outdoor"],
      "additionalProperties": false
    }
  },
  "required": ["couple", "venue"],
  "additionalProperties": false
}
```

JSON, YAML and TypeScript spell the value `false`. A Python dict spells it `False`.